Claude Platform on AWS takes requests at its own host and uses the standard Claude API paths:

```
Base URL: aws-external-anthropic.{region}.api.aws
Path:     /v1/{endpoint}
```

A request authenticates either through AWS IAM with SigV4 signing or with a Claude Platform on AWS API key. Beta features pass through when the request carries `anthropic-beta` headers, though some feature limitations apply.